**Q: I already run a Claude Code plugin that renders its own line above the prompt. What happens if I add Token Weather alongside it?**

The two plugins may contend for the same space. Token Weather, a mod in the anthropics/claude-code-playground repository, draws its context window forecast through the `ui.render` hook with `{component: "AbovePrompt"}`. `AbovePrompt` is the component for the band above the prompt in the terminal.

Token Weather's README warns that there is one band per Claude Code session, so another plugin that draws `AbovePrompt` competes with Token Weather for the same band. Check whether your existing plugin draws that component. To load Token Weather for a single session, run this from the repository's `claude-code/mods` folder:

```bash
claude --plugin-dir ./token-weather
```